**Q: I have an Admin API key. It's the most powerful key, so I can send Messages requests with it too, right?**

No. An Admin API key can't call Claude at all. Claude Platform has two kinds of API key, each named after its main job, and one isn't a bigger version of the other. A Developer API key works with the APIs that call Claude, such as Messages, Files and Managed Agents. An Admin API key works with the APIs that manage an organization and report on it, such as the Admin API and the Compliance API. For your Messages requests, use a Developer API key. Keep the Admin API key for organization tasks like managing workspaces.